A good first sales task for Claude can be one you have done several times before, because you already know what a good result looks like. A quarter-end territory review is an example. You can ask Claude for a review deck, which others such as your manager can comment on slide by slide before the meeting, or for a customer one-pager, a designed page made from the same account facts with internal numbers left out.